**Q: I set my Zoom Meeting SDK bot on Linux to 8 join attempts, two minutes apart, with 4 reconnect tries starting at a 3-second delay. I believe that's all within what the Zoom plugin's bot guide recommends. Correct?**

Yes, all four values fit. The Linux Meeting SDK bot guide in the partner-built Zoom plugin (`anthropics/knowledge-work-plugins`) recommends 3 to 10 join retry attempts and a join retry interval between 30 seconds and 5 minutes. For reconnecting after a dropped connection mid-meeting, it recommends 2 to 5 attempts and a base delay of 1 to 5 seconds. These map to the settings `join_retry_attempts`, `join_retry_interval_ms`, `reconnect_max_attempts` and `reconnect_base_delay_ms`, with the interval and delay expressed in milliseconds.